`slack_workspace_id` is one of the read-only String attributes on each entry of `items` in the Anthropic Terraform provider's `anthropic_beta_claude_tag_bundle_targets` data source, which lists the places where a Bundle is attached. It holds the identifier of the Slack workspace that the Bundle is attached to. Values of this attribute start with `slws_`. The provider, `anthropics/anthropic`, is in public beta.

```hcl
data "anthropic_beta_claude_tag_bundle_targets" "example" {
  bundle_id = "capp_..."
}

output "workspaces" {
  value = data.anthropic_beta_claude_tag_bundle_targets.example.items[*].slack_workspace_id
}
```